A pipeline at a publishing house crashes on `outputs[0]` during some memory reorganization runs. On other runs it grabs a store ID early and reads half-finished notes.

Both symptoms come from how a dream reports its result. A dream is the asynchronous Claude API job created by `POST /v1/dreams` (beta, `anthropic-beta: dreaming-2026-04-21`; research preview) to reorganize a memory store from past sessions. Its `outputs` field is a one-item array naming the result store:

```json
"outputs": [{"type": "memory_store", "memory_store_id": "memstore_..."}]
```

That store is new when `output_behavior` is `create_new` and is the input store under `update_existing`. The array is empty while the dream is `pending` and briefly after it starts `running`, and it can stay empty if the dream fails or is canceled before recording the store. The store holds the complete result only once `status` is `completed`, so the pipeline should wait for that.